**Q: Five Claude Tag Bundles all need the same Anthropic-published plugin. Do I have to click through claude.ai five times?**

One addition in claude.ai is enough to learn the ID. The Plugins API doesn't list plugins that Anthropic published, so you discover the `plugin_` ID through a Bundle that should run the plugin:

1. Read that Bundle's plugins with the Claude Tag API.
2. Add the plugin to that Bundle in claude.ai.
3. Read the plugins again and spot the new ID.

The ID also works with other Bundles, so you can include it in API updates for the remaining four. Each update replaces that Bundle's whole list, so send its existing IDs too. The Claude Tag API is in beta and limited to Claude Enterprise organizations.